**Q: Did Aura Intelligence actually test Claude against other models before picking it? I assume they did some kind of comparison.**

They did. Aura Intelligence, a workforce analytics company, evaluated multiple AI models and then selected Claude in Amazon Bedrock for its accuracy and contextual understanding, according to Anthropic's case study. Setareh Lotfi, technical leader at Aura, described the comparison this way: "We ran four different models across competitors, and with Claude we had close to 94% accuracy." Context mattered to Aura because its earlier manual lookups and fuzzy matching couldn't account for how a job title's meaning changes from one industry to another.